**Website access for Claude Science code in the cloud**

Settings > Capabilities is where a site is added so that Claude Science code running in the cloud can reach it. After adding the site, wait a few minutes and then start a new chat. On Team and Enterprise, ask your admin to add it instead. Cloud code in Claude Science (beta) can reach the sites that your plugins and settings allow.